**Q: Is there a Claude integration that lets me ask security questions in plain English and also sorts the data people share with Claude?**

Eon does both. Its integration with the Claude Compliance API provides AI governance for Claude through automated data classification and natural-language security queries, which helps enterprises maintain visibility and control over sensitive data shared with AI tools.

The Compliance API is the interface that security and compliance platforms build on to monitor Claude activity, and it is available to Claude Enterprise plans and Claude Platform customers. The data differs by product: Claude Enterprise exposes conversation content such as chats, uploaded files, and projects, while Claude Platform exposes activity feed events but no prompts or model responses. In a Claude Enterprise organization, only the Primary Owner can enable the Compliance API.